Professor Okafor supervises a criminal defense clinic and knows that a late filing lands on her. She asks how much notice a tracking tool would give, and whether a missed date could drop out of view.

The `/deadlines` skill in Anthropic's claude-for-legal legal-clinic plugin warns at configurable thresholds, by default 14, 7, 3 and 1 days before a due date, with the cadence read from the clinic's `CLAUDE.md`. Overdue items stay flagged until someone explicitly resolves them. When the semester turns over, handoffs through `/semester-handoff` carry the deadline list forward to the next student. The skill is calibrated this way because the supervising attorney is on the hook for a missed deadline. The plugin has no scheduled behavior, so warnings appear only when `/deadlines` is run, or `/status`, which routes to it for deadline checks.